# Reading a signed `bedrock-mantle` request line by line

The command below asks Claude in Amazon Bedrock for a reply from a terminal. It uses cURL because the `ant` CLI does not sign requests for the `bedrock-mantle` endpoint. (The CLI can call `bedrock-runtime`, the other Bedrock endpoint.) An Anthropic SDK is the alternative to cURL.

```bash
curl https://bedrock-mantle.us-east-1.api.aws/anthropic/v1/messages \
  --aws-sigv4 "aws:amz:us-east-1:bedrock-mantle" \
  -u "$AWS_ACCESS_KEY_ID:$AWS_SECRET_ACCESS_KEY" \
  -H "x-amz-security-token: $AWS_SESSION_TOKEN" \
  -H "content-type: application/json" \
  -H "anthropic-version: 2026-10-21" \
  -d '{
    "model": "anthropic.claude-opus-5-5",
    "max_tokens": 1024,
    "messages": [
      {"role": "user", "content": "Hello, Claude"}
    ]
  }'
```

- **URL.** It fills in the template `https://bedrock-mantle.{region}.api.aws/anthropic/v1/messages`, here with `us-east-1`.
- **`--aws-sigv4`.** This option has cURL sign the request. Its value, `aws:amz:us-east-1:bedrock-mantle`, repeats the region from the URL and ends with `bedrock-mantle`.
- **`-u`.** It carries the access key ID and the secret access key, joined by a colon.
- **`x-amz-security-token`.** This header holds the session token from `AWS_SESSION_TOKEN`.
- **`content-type`.** The value is `application/json`, matching the body.
- **`anthropic-version`.** The value is `2026-10-21`.
- **Body.** Three fields appear: `model`, `max_tokens`, and `messages`. The model ID in this request is `anthropic.claude-opus-5-5`.

Developers who know the Claude API will recognize the body, since `bedrock-mantle` takes the same request shape. Streaming on this endpoint uses standard server-sent events (SSE).

Amazon Bedrock sets access criteria per model, so the AWS account needs model access enabled for the model named in the request.